Setting `inference.gateway.streaming` to `false` is the last of three steps that turn off streaming in self-hosted Claude Managed Agents:

1. Raise the read timeouts of the model gateway and its proxies to match `limits.model_call_timeout`, which defaults to 20 minutes.
2. If the server uses another provider, remove the settings that `gateway` doesn't accept, such as `inference.model_fallback`, or the server won't start. Then switch to the `gateway` provider.
3. Set `inference.gateway.streaming` to `false` and apply the change.